**Q: A colleague told me the Redshift Data API can send out an event once my query is done. Is that true, and how would I switch it on?**

Your colleague is right. The `ExecuteStatement` action of the Amazon Redshift Data API, which submits a SQL statement, has a boolean request field called `WithEvent`. According to the redshift-api skill in Anthropic's claude-tag-plugins repository, setting `WithEvent: true` publishes an EventBridge event when the statement finishes. Add it to the request body next to the connection fields and the SQL:

```json
{
  "ClusterIdentifier": "my-cluster", "Database": "dev", "DbUser": "me",
  "Sql": "SELECT * FROM t WHERE id = :id",
  "Parameters": [{"name": "id", "value": "42"}],
  "WithEvent": true
}
```